**`fail_mode` in `inference_hooks_config_updated`**

`fail_mode` is a string on the Claude Compliance API's `inference_hooks_config_updated` activity, returned by `GET /v1/compliance/activities` when an organization's Inference hooks configuration is created or updated. It describes how requests are treated when the Inference hooks endpoint, the address that prompts and responses are sent to, cannot be reached. With `fail_open`, requests are allowed. With `fail_closed`, they are blocked.